A product manager for internal tooling built an automation service for one narrow job, and colleagues keep asking it to do unrelated chores. He is curious whether that kind of drift has happened at bigger companies.

Spotify's Honk followed that path. Niklas Gustavsson, Spotify's Chief Architect and VP of Engineering, said on Office Hours with Boris Cherny that Honk started as a way to automate code changes and to schedule and orchestrate them over all of Spotify's repositories. Pretty quickly, engineers figured out it was useful for other things as well. One example he gave was mentioning it on Slack and having it do a task. The wider use came from engineers finding these applications, and Gustavsson said Honk has grown into "a much more ubiquitous tool" for Spotify.